**Scaffolding a remote MCP server for Cloudflare Workers, Express or FastMCP**

A developer planning to run a Model Context Protocol (MCP) server on Cloudflare Workers, or in a portable Express/FastMCP setup, can have a coding agent start from an existing scaffold. Both options belong to the remote Streamable HTTP deployment path, and both are included in `build-mcp-server`, the reference agent skill found in the `mcp-server-dev` plugin.